# Review Comments: Desktop Automation Agent Upgrade on Amazon Bedrock

The pull request moves a desktop automation agent from Claude Opus 5.5 to Claude Opus 5.6 on Amazon Bedrock. It changes the model but leaves the application's own Python tool setting untouched:

```python
COMPUTER_TOOL = "computer_20251124"
```

**Blocking: computer use tool.** Claude Opus 5.5 accepts `computer_20251124` on Amazon Bedrock, but Claude Opus 5.6 returns a 400 error for it. Change the value and update the agent loop to match, since the constant alone doesn't complete the move:

```python
COMPUTER_TOOL = "computer_toolset_20260801"
```

**Check wherever these features are used.** The same codebase has other agents scheduled for Claude Opus 5.6, and three more differences apply to them.

- *MCP server names.* With the MCP connector, some names that pass on Claude Opus 5.5 draw a 400 error on Claude Opus 5.6. A server called `localhost:8080` fails because of the colon. Short names limited to ASCII letters, digits, hyphens and underscores are fine as they are. Test the rest, and rename whatever the API rejects.
- *Mixed tool calls.* A loop that expects only one kind of tool call per response deserves another look. Claude Opus 5.6 calls server tools and client tools together in one response more often than Claude Opus 5.5, so any agent with both kinds needs that case checked.
- *Context editing (beta).* This feature can clear old tool results from a conversation. Claude Opus 5.5 is warned beforehand and Claude Opus 5.6 is not, so an agent that waits for the warning before saving results can lose them. Confirm that needed results are saved in time.